**Four systematic biases of an LLM judge**

When the quality of a Claude API application's output cannot be checked by exact match or a unit test, an eval often uses an LLM judge: a model that reads candidate responses and scores or ranks them. Such a judge can be swayed by things unrelated to quality. Four biases each have a specific countermeasure.

*Position bias* arises in pairwise comparison, where the judge sees response A and response B and picks one. The slot that a response occupies can influence the verdict. The remedy is to randomise which response is A for every case, or to score both orders and average the two results.

*Verbosity bias* is the preference for length. Left uninstructed, judges reliably favour the longer answer, so the judge prompt should say that length earns nothing for its own sake.

*Self-preference* concerns the choice of judge. One drawn from the same family as a model under test tends to like outputs that resemble its own. The exact model under test should therefore not grade itself. For close calls, a judge from a different family or a small jury of several judges is worth considering.

*Label deference* comes from how the candidates are presented. A judge should not learn which response is the "reference", the "baseline" or the "human" one.

The fixes sit in different parts of the eval. Ordering is handled by the code that assembles each comparison, length and labels by what the judge is shown and told, and self-preference by which model is configured as the judge.